**Q: I just cloned Anthropic's financial-services repo and I'm hunting for an agent's system prompt. My guess is that the markdown file in the agent's `agents/` folder is the real one. Is that right?**

Yes. In anthropics/financial-services, each named agent has a plugin at `plugins/agent-plugins/<slug>/`, where `<slug>` stands for the agent's directory name, and `agents/<slug>.md` inside it is the canonical system prompt. That single file serves both wrappers, the Claude Cowork plugin and the Claude Managed Agent template.

```
plugins/agent-plugins/<slug>/
├── .claude-plugin/plugin.json
├── agents/<slug>.md
└── skills/
```

Alongside the prompt sit `.claude-plugin/plugin.json` and a `skills/` folder. The skills there are bundled copies synced from `vertical-plugins/`, not the originals.